**Which steps make a Claude Code cloud setup script too slow?**

*I suspect my setup script is timing out, but it does a dozen things. Which kinds of steps are the usual suspects?*

Start with the heavy ones. Pulling large Docker images, syncing full dependency trees and downloading model weights often push a Claude Code cloud setup script past its limit, which is roughly five minutes for building the environment cache.

Ordering matters as well, because the budget applies to the script's total time. These steps are especially likely to exceed it when they run one after another. When the script goes over, new cloud sessions can stall on the setup script step or fail with a generic container error before the script finishes.